Every Monday, Tomás exports warehouse figures from BigQuery into a spreadsheet because the shift supervisors at his logistics company have no BigQuery access. The copying eats his morning.

Live sharing, a beta feature of Claude Data, fits this job. Claude Data builds dashboards from connected data sources, and live sharing lets people in Tomás's organization see a dashboard's results through his connections, saved results included. On Team plans it is on by default; on Enterprise plans it is off by default. He opens the dashboard's **Sources** menu and selects "Your access" next to each MCP connector, the link between Claude and the data source.

Because the dashboard then runs on his access, every person he shares it with sees those results whether or not they can reach BigQuery themselves. Tomás checks each chart before sharing.